A trip through a home-renovation estimator has a dead spot: the main agent's text appears as it is written, but the panel for the plumbing subagent stays blank until a finished message lands. The app runs on Claude Managed Agents and already uses event deltas, previews of text during generation, on the session-level stream.

On July 22, 2026, session thread event streams gained the same support. The thread endpoint accepts the `event_deltas[]` query parameter that the session-level stream takes:

```
GET /v1/sessions/{session_id}/threads/{thread_id}/stream
```

Opening the plumbing subagent's thread with that parameter previews its text as the model generates it. On the session-level stream, where deltas arrived on June 30, 2026, `event_start` and `event_delta` events precede the complete `agent.message` event.

A connection previews only the thread it is reading, so live plumbing and electrical panels need one connection each.